Developers who want to see Zoom's Meeting SDK for Web inside a React project using TypeScript and Vite are pointed to `zoom/meetingsdk-react-sample` on GitHub by the `zoom-meeting-sdk-web` skill, which ships in the partner-built Zoom plugin in Anthropic's knowledge-work-plugins repository. For official samples covering the full-page Client View as well as the embeddable Component View, the skill lists a different repository, `zoom/meetingsdk-web-sample`.